A nurse manager started logging in to Claude, got called away to a meeting, and came back to a failed attempt. She wondered whether her account was broken. Her hospital group deploys Claude Desktop on 3P, with Microsoft Foundry as the third-party provider and in-app Entra ID sign-in.

Her account wasn't the problem, because each sign-in attempt has a time limit. The device-code and broker flows allow five minutes, and the browser flow allows ten minutes. If the user does not finish within the limit, the attempt fails. To start over, she clicks **Sign in with Microsoft** and completes the steps in one sitting. Which limit applies depends on the flow her administrator chose in `inferenceFoundryAuthFlow`, where device code is the default.